**Q: With Managed Agents, everything runs on Anthropic's servers, tools included, right?**

Not necessarily. Managed Agents separates two things: the agent loop and tool execution. The loop is hosted by Anthropic, and your application exchanges events and streamed results with it through the client SDKs or the REST API.

Tool execution has two possible homes. It can happen in a cloud sandbox that Anthropic manages, or in a self-hosted sandbox that runs on your own infrastructure. Picking Managed Agents over hosting the Claude Agent SDK yourself therefore still leaves you a choice about where the tools run, even though the loop itself stays with Anthropic in both setups.